Inline JWKS rotation, the upkeep of signing keys registered directly on an Anthropic federation issuer for SPIRE, follows a fixed sequence. The new key goes into the JSON Web Key Set before workloads begin presenting it to authenticate to the Claude API. The superseded key comes out afterward, once the tokens signed with it have expired. Leaving out the removal is a security risk, since Anthropic trusts a stale inline key indefinitely. The sequence repeats at every SPIRE rotation, which by default happens on the 24-hour `ca_ttl` schedule.